**A results sheet for comparing Claude models and effort levels on cost**

This template records an eval-driven search for a cheaper Claude configuration. Each line describes one cell, meaning one Claude model at one effort level. The cells probed in sequence make up the cost walk.

| Column | What to enter |
|---|---|
| Role | Walk cell or quality reference |
| Verdict | Pass or fail against the quality floor |
| Telemetry | Realized thinking tokens, output tokens and tool rounds, per case |
| Cache state | Warmed or cold |
| Billing basis | Harness ledger or API billing |

**Verdict and telemetry.** One eval pass supports a pass/fail entry and nothing finer, so the sheet has no rank column. The per-case telemetry is what a lone run reports honestly.

**Comparing thinking tokens.** Check this figure against the same model's previous effort level. An unchanged figure means the effort dial is dead for that model family. Mark the model as exhausted, because its higher settings repeat the same cell at a higher price.

**Cache state.** Walk readings are cache-cold. Any line that was not warmed overstates production cost by the cache rate and needs the "cold" label.

**Billing basis.** Fill this in on every line. A ratio between two lines that share a basis is sturdier than either absolute figure.

**Role.** At most one line is the quality reference: the top tier at high effort, or the frontier tier above the grid at low effort. The walk never runs that expensive corner, so this line is the measurement of the quality ceiling. It stays outside the walk, is declared in the plan, and may be dropped when the budget is tight.